Two developers at a logistics company have each assembled a directory of add-ons for their colleagues. Tomasz published his in a public GitHub repository, while Aiko has hers on her laptop. Both want to know whether the work would load into claude.ai before anything is hooked up.

The beta Claude API has a check for each case. A plugin marketplace is the place where Plugins live, and two endpoints report whether one would synchronize into claude.ai:

```
POST /v1/organizations/plugin_marketplaces/validate_repository
POST /v1/organizations/plugin_marketplaces/validate_archive
```

Tomasz uses `validate_repository`, which checks a marketplace held in a public GitHub repository. Aiko uses `validate_archive`, which checks a marketplace uploaded as a `.zip` of the marketplace directory. Neither call connects the marketplace or stores it, so both developers can get their answer without adding the marketplace to the organization.